**Can old prompt text make answers worse, not just pricier?**

*I always thought leftover prompt cruft just wasted tokens. Could it really be lowering accuracy on Claude Opus 5?*

It could. Stale text comes in two kinds: instructions followed too literally cost money, while text that no longer fits the model costs accuracy. In Anthropic's support-desk evaluation, three patterns belonged to the second kind:

- a retired thinking setting
- contradictory rules
- a hand-rolled scratchpad that conflicts with the model's own thinking

Taking out each one restored accuracy on Claude Opus 5. Check your prompts and request code for these three, or run `/claude-api prompt-audit` in Claude Code, which reports what was written for a different model.